# Handover note: the WIF jobs that still need a person

You are inheriting the pipeline that manages our Workload Identity Federation (WIF) setup on Claude Platform. WIF lets a workload trade a JWT from its identity provider for an Anthropic token that acts as a service account. The pipeline creates issuers, service accounts and federation rules through the Admin API, but a few tasks will always land on you.

**How the pipeline signs in.** It holds a federated OAuth token with the `org:admin` scope. Do not swap in an Admin API key: the service-account, issuer and rule endpoints reject those keys on reads as well as writes.

**Rules it may touch.** Over OAuth, only rules whose `oauth_scope` is `workspace:developer` or `workspace:inference` can be created or changed. A rule scoped `org:admin`, `workspace:manage_tunnels` or anything else is made and edited in the Claude Console. Signing in yourself with `ant auth login --profile admin --admin` does not get around this, since that token is also OAuth.

**The admin service account.** The bootstrap rule that gives the pipeline its `org:admin` token must target a service account with `organization_role` set to `admin`. The pipeline's federated token cannot write that value, whether the account is new, existing or already `admin`. Use your interactive token or the Console.

**The bootstrap issuer.** An issuer that backs a rule scoped outside the two workspace scopes above is closed to OAuth updates. We registered a separate issuer just for the bootstrap rule, which leaves the issuers behind our deploy rules editable from code. Keep them apart.

**People.** When an admin joins, changes or leaves, the pipeline cannot help. Federated tokens are unable to invite, change or remove organization admins.